Remote MCP server support in Claude Code was announced by Anthropic on June 18, 2025, and was available in the product at the time of the announcement. An MCP server exposes tools and resources that Claude Code can access, and a remote one is run by a vendor instead of on the developer's side. With the feature, developers can connect their favorite tools and data sources to Claude Code and personalize their coding experience without needing to manage local servers.